The test PDF has landed in storage, yet nothing shows in the project folder of a construction-management app. Its developer wonders which step is left.

A Claude connector upload, built on the experimental MCP extension File Uploads and Downloads (`io.modelcontextprotocol/files`), takes two calls. The first returns an upload request with a `requestState` value, and the tool runs on the second. To test the second call with curl, she resends the first call with the same headers and two changes to the body: `"id": 1` becomes `"id": 2`, and `"requestState"` goes beside `"name"` in `params`, set to the value that her server returned.

```json
{"jsonrpc": "2.0", "id": 2, "method": "tools/call", "params": {
  "name": "save_to_folder",
  "requestState": "...",
  "arguments": {"folderId": "fld_8c1a", "file": {
    "id": "file-1", "name": "Q3 report.pdf",
    "mimeType": "application/pdf", "size": 41204133}},
  "_meta": {
    "io.modelcontextprotocol/protocolVersion": "2026-07-28",
    "io.modelcontextprotocol/clientInfo": {"name": "test", "version": "1"},
    "io.modelcontextprotocol/clientCapabilities": {"extensions": {
      "io.modelcontextprotocol/files": {"upload": {}, "download": {}}}}}}}
```

The tool then runs, and the server responds with its result.